**When a tool falls back to its toolset's settings**

A tool that once had settings of its own can begin behaving like the rest of its toolset, down to being enabled or disabled with it. In the Claude Managed Agents beta on Amazon Bedrock, this follows from sending the toolset without that tool's individual settings, for example in an agent update. What you omit is dropped and not carried over from the earlier definition. To preserve a tool's own policy or disabled state, include its entry in the toolset's `configs` each time you send the toolset.